**If my Node worker crashes halfway through a Claude Managed Agents tool call, do I need a database to remember where it was?**

Anthropic's TypeScript reference custom tool loop tracks call state without one, because the session's own events are the record. Each time it connects, first or fiftieth, it empties its in-memory structures and replays everything:

```typescript
const sessions = client.withOptions({ maxRetries: 10 }).beta.sessions;

seen.clear();
calls.clear();
states.clear();
done = false;
for await (const event of sessions.events.list(session.id)) track(event);
```

Here `seen` holds processed event IDs, `calls` the tool-call events, `states` each call's outcome, and `track` updates them. Nothing relies on what a previous stream delivered. The price is repetition: a custom tool that was mid-run when the process died gets executed again, so write tools that are safe to repeat.